For something like two thousand records pulled every night, a scheduled export is usually the better route, since Zapier charges per task and the bill becomes unreasonable. Writing a custom integration against the app's raw API is ruled out even then. Claude's instruction is to halt and tell the business owner plainly, so that an oversized Zapier bill is not offered as the sole choice. The guidance comes from `use-zapier.md`, which the build-connector skill uses in Anthropic's Small Business plugin.